Effort, on Claude Opus 5.6 (`claude-opus-5-6`), is the setting that controls how much the model thinks. It has five levels: `low`, `medium`, `high`, `xhigh` and `max`. A Messages API request that names no level gets `medium`, the default. The level is passed as the `effort` key inside `output_config`, as in this Python call:

```python
client = anthropic.Anthropic()

response = client.messages.create(
    model="claude-opus-5-6",
    max_tokens=4096,
    messages=[{"role": "user", "content": "..."}],
    output_config={"effort": "medium"},
)
```